An admin evaluating a skill or plugin in Claude Enterprise needs to know its permitted behavior at run time, which people may build it and which may use it, and the route by which it travels from its author to the rest of the organization. Those three matters of runtime permissions, creation and use, and distribution together make up the governance of customizations.